For users in the European Union, Anthropic has one point of contact under the DSA, and it takes the form of a chat. An EU user looking for that single contact point opens a support inquiry through a chat tool in the Claude Help Center. The tool with this role is the one on the page named "Designated Point of Contact for Users in the EU".